The Video SDK Token Contract Test Spec is a reference file belonging to the video-sdk skill of the partner-built Zoom plugin, which lives in Anthropic's knowledge-work-plugins repository on GitHub at `partner-built/zoom-plugin/skills/video-sdk/references/token-contract-test-spec.md`. It defines a single backend token contract, meaning the fields a client sends to the backend and the fields it gets back, along with a single validation sequence. Zoom Video SDK clients on Android, iOS, macOS and Unity all use that same contract and sequence.